About three paused turns in every hundred marked the point where the two prompt cache durations, 5 minutes and 1 hour, cost the same on a job that triaged 20 issues. On either side the order differed: without pauses a session cost $2.42 USD on the short duration and $3.09 on the long one, while at 10% paused it cost $4.50 and $2.96. Anthropic measured that break-even as 3.1% of turns on Claude Fable 5.1.